Global instructions and project instructions are the two places where memory from Claude Enterprise goes after a move to Claude Desktop on 3P, the desktop app set up to route inference through a third-party provider. Memory moves by hand. Each user asks Claude in claude.ai to write out their memories, copies the text, and pastes the parts worth keeping. Global instructions are edited at Settings > Cowork by clicking "Edit" next to Global instructions, and they are included in every session. Text added to a project's instructions applies to every session in that project.